**Passing `budget` in the Python SDK**

The `budget` argument of `client.beta.sessions.create` takes a complete spend cap for a Claude Managed Agents (beta) session and sits beside `agent` and `environment_id`:

```python
session = client.beta.sessions.create(
    agent=agent.id,
    environment_id=environment.id,
    budget={
        "type": "limit",
        "max_list_cost": {"amount": "125", "currency": "USD"},
    },
)
```

`type` has one value, `"limit"`. `currency` is an uppercase ISO-4217 code, and only `USD` is supported. The `amount` is in cents, so this session is capped at $1.25.